The Rocket Lawyer plugin for Claude, which connects users with Rocket Lawyer's network of attorneys, provides ten tools. Its Claude marketplace listing names them in this order:

- `ask_an_attorney`
- `check_entitlement`
- `create_consult`
- `get_all_questions`
- `get_attorney_availability`
- `get_practice_areas`
- `get_question_status`
- `get_rocketlawyer_legal_options`
- `prepare_document_upload`
- `submit_consult`

The listing gives the tool names only and includes no individual descriptions for them.